A podcast network's release script compares scan error reasons against a list of strings, yet every error falls through to the default branch. The logged values look almost right, with only the punctuation differing.

The cause is the beta the script sends. Plugins API requests on Claude Platform that send the `ce-plugins-2026-09-01` beta receive the `reason` values of an `errored` `content_scan` with hyphens in place of underscores.

| Underscore form | With `ce-plugins-2026-09-01` |
| --- | --- |
| `scan_invalid_archive` | `scan-invalid-archive` |
| `scan_did_not_finish` | `scan-did-not-finish` |
| `scan_unavailable` | `scan-unavailable` |

As long as the script sends that beta, its comparisons need the hyphenated spellings. Another option is to replace hyphens with underscores in `reason` before matching, so that one list covers both forms.